`--fallback-model` configures a model that Claude Code switches to after an availability error. The fallback takes over for that turn only. Claude Code reports the switch with a notice in the transcript, and it does not appear as a change in `/model`. Checking the active model with `/model` therefore doesn't catch this kind of fallback, and the transcript is the place to look for it.